**Context editing, task budgets and memory in C#: a textbook passage**

Three Claude API features that an agent developer may reach for are context editing, task budgets and the memory tool. In the Anthropic C# SDK they fall on both sides of the beta line. Beta features are called through `client.Beta.Messages.*` with types from `Anthropic.Models.Beta.Messages`, while non-beta features use `client.Messages.*` with types from `Anthropic.Models.Messages`.

Context editing is beta. The edit that clears tool uses is `BetaClearToolUses20250919Edit`, placed in the `Edits` list of a `BetaContextManagementConfig`:

```csharp
using Anthropic;
using Anthropic.Models.Beta.Messages;

AnthropicClient client = new();

var response = await client.Beta.Messages.Create(new MessageCreateParams
{
    Model = "claude-opus-5-6",
    MaxTokens = 4096,
    Betas = ["context-management-2025-06-27"],
    ContextManagement = new BetaContextManagementConfig
    {
        Edits = [new BetaClearToolUses20250919Edit
        {
            Trigger = new BetaInputTokensTrigger(30000),
            Keep = new BetaToolUsesKeep(3),
            ClearAtLeast = new BetaInputTokensClearAtLeast(5000)
        }]
    },
    Messages = [ new BetaUserMessageParam { Content = "Continue the task." } ],
});
```

The flag has to match the edit. `compact-2026-01-12` belongs to `BetaCompact20260112Edit` and is the wrong value for this request. `Trigger`, `Keep` and `ClearAtLeast` each take a type of their own, as the listing shows, and all three may be left out.

Task budgets are also beta and travel the same client path. The budget is written as `TaskBudget = new BetaTokenTaskBudget { ... }` inside a `BetaOutputConfig`.

The memory tool sits on the other side. Its class is `MemoryTool20250818`, and a `client.Messages.*` request turns it on with `Tools = [new ToolUnion(new MemoryTool20250818())]`. Both namespaces define a `MessageCreateParams`, so the one imported has to match the client path being called.